The Usage and Cost API, a legacy Claude Platform API for Claude Console organizations, supports accurate usage tracking and cost reconciliation. For tracking, it supplies precise token counts and usage patterns, so an organization need not depend only on counting tokens from API responses. For reconciliation, it gives finance and accounting teams the data to match their internal records against Anthropic billing. The endpoints are `/v1/organizations/usage_report/messages` and `/v1/organizations/cost_report`.